An IT procurement lead has a list of the security tools his company pays for and wants to know which kinds could also receive Claude activity. One of his smaller vendors has already built a connector and asks how to get it listed.

Integrations built on the Claude Compliance API come from providers in these categories: DLP (data loss prevention), SASE (secure access service edge), data security, SIEM (security information and event management) and security operations, identity, eDiscovery, AI security posture management, and AI observability and telemetry infrastructure. He can compare his list with Anthropic's list of available integrations, bearing in mind that the Compliance API is available to Claude Enterprise plans and Claude Platform customers.

The vendor has a route as well: a security, compliance or IT platform that has built a Compliance API integration can apply to join the integrations program.